**Q: As a bookkeeper, I want exact definitions. How does the report-builder skill's QuickBooks example calculate sales, receivables aging and labor?**

The example is the "Monday operating pack", a sample report spec (saved report definition) from the report-builder skill in Anthropic's Small Business plugin. Its three metric lines are:

```
Sales          =  sum of invoice totals, excluding tax   [QuickBooks]
AR aging       =  open invoices bucketed 0-30 / 31-60 / 61+ days past due   [QuickBooks]
Labor percent  =  payroll expense / net revenue          [QuickBooks]
```

Sales is the sum of invoice totals with tax left out. AR (accounts receivable) aging sorts open invoices into three buckets: 0-30, 31-60 and 61+ days past due. Labor percent divides payroll expense by net revenue. All three metrics draw on QuickBooks.